# Worked example: one tool round trip in the Claude Messages API

`POST /v1/messages` accepts an optional body parameter, `tools`, an array of definitions for tools the model may use. This example follows a client tool, meaning one that your own code executes. Server tools, such as the web search tool, each have their own behavior and aren't described by these steps.

**Step 1: define the tool.** The definition holds a `name`, an `input_schema` in JSON Schema, and a `description`, which is optional but strongly recommended. This array is the value of `tools`:

```json
[
  {
    "name": "get_stock_price",
    "description": "Get the current stock price for a given ticker symbol.",
    "input_schema": {
      "type": "object",
      "properties": {
        "ticker": {
          "type": "string",
          "description": "The stock ticker symbol, e.g. AAPL for Apple Inc."
        }
      },
      "required": ["ticker"]
    }
  }
]
```

**Step 2: read the call.** Suppose the user asks "What's the S&P 500 at today?" The response might contain a `tool_use` content block, which represents the model's use of the tool:

```json
{
  "type": "tool_use",
  "id": "toolu_01D7FLrfh4GYq7yT1ULFeyMV",
  "name": "get_stock_price",
  "input": { "ticker": "^GSPC" }
}
```

**Step 3: run it.** Your code calls its own `get_stock_price` function with the generated input, `{"ticker": "^GSPC"}`.

**Step 4: report back.** Returning the outcome is optional. When you do return it, put a `tool_result` content block in a subsequent `user` message, and copy the `id` of the call into `tool_use_id`:

```json
{
  "type": "tool_result",
  "tool_use_id": "toolu_01D7FLrfh4GYq7yT1ULFeyMV",
  "content": "259.75 USD"
}
```